Samir has outgrown the quick tables he started with. His FHIR project now needs full sample records, a login flow, long result lists split into pages, and grouped writes, and he wants to know where the deeper guidance is.

The fhir-developer skill in Anthropic's Claude for Healthcare plugin includes four reference files, one for each need:

- `references/resource-examples.md` holds complete JSON structures for Patient, Observation, Encounter, Condition, MedicationRequest, OperationOutcome and CapabilityStatement.
- `references/smart-auth.md` covers SMART on FHIR authorization: OAuth flows, v1/v2 scope syntax, backend services and scope enforcement.
- `references/pagination.md` covers search result pagination, the `_count`/`_offset` parameters and link relations.
- `references/bundles.md` covers transaction vs batch semantics, atomicity and processing order.

Samir opens `smart-auth.md` for the login work and `bundles.md` to choose between a transaction and a batch.